**Excel features that Claude Sheets does not support**

Claude Sheets, the beta spreadsheet built into Claude, does not support five Excel features: macros, VBA, Power Query, DAX, and print layout. It covers common spreadsheet work, with over 250 functions, and it can import from Excel and export as .xlsx, but those five features fall outside what it handles. When a file has to stay in Excel, Claude for Excel brings Claude to the file there. Claude Sheets is offered on Pro, Max, Ultra, Team, and Enterprise plans.